On Kwame's laptop, Claude Code sends test files to the team's lab-notebook connector without trouble. His colleague Ruth asks for the same thing, and no file moves and no error appears. Her shell profile exports `DO_NOT_TRACK`, which she set long ago.

Claude Code doesn't transfer connector files in a session where `DISABLE_TELEMETRY`, `DO_NOT_TRACK`, or `CLAUDE_CODE_DISABLE_NONESSENTIAL_TRAFFIC` is set. Any one of these environment variables is enough to stop uploads to a tool on a remote MCP server and downloads from it. The fix is to unset all three before starting the session:

```bash
unset DISABLE_TELEMETRY DO_NOT_TRACK CLAUDE_CODE_DISABLE_NONESSENTIAL_TRAFFIC
```

File transfers use the experimental File Uploads and Downloads MCP extension, so expect breaking changes to it.